A file mounted in a Claude Managed Agents session (beta) receives a new `file_id`, distinct from the ID returned by the original Files API upload. The new ID references the instance of the file within that session. Java names the field `fileId`, PHP `fileID`, and C# and Go `FileID`. Such session copies are not counted against your Files API storage limits.